**New to Managed Agents here. I keep seeing "workflow" and "workflow run". What are they, and does my agent sit blocked while one is going?**

They belong to dynamic workflows, a feature of Claude Managed Agents (beta) on the `multiagent_20261001` type. A workflow is a program that the agent itself writes. It runs many agents in phases and combines what they return. A workflow run is the execution of that program, which the server carries out in the background.

Your agent isn't blocked. While the run goes on, it can keep working or end its turn. For example, an agent handed hundreds of documents can write a workflow that has many agents review them and merges their findings. The agent starts a run when its `system` prompt says the task calls for one, and you can follow the run by its phases and read each of its threads.